A climbing gym's membership site, written in PHP, forwards route questions to Claude Managed Agents (beta). The developer installs the PHP SDK release for Claude API version 2026-10-21, and the chat box now crashes on the line that wraps the member's words. PHP throws "Unknown named parameter".

The cause is a leftover `type:` argument. A text block's `type` can hold only one value, so the SDK now sets it by default and `with()` has no such parameter. Delete the argument:

```php
// Before
ManagedAgentsTextBlock::with(text: 'Hello Claude!', type: Type::TEXT);

// After
ManagedAgentsTextBlock::with(text: 'Hello Claude!');
```

Calls without named arguments need a separate check. In a positional `with()` call, every argument that followed `type` moves up by one place. The JSON that the SDK sends stays the same.